Farah, a release engineer, is asked in a review meeting how Claude can push branches from a remote machine. A colleague assumes that her git token and signing key must be sitting on that machine's disk where any script could read them.

For Claude Code cloud sessions in Anthropic-hosted environments, that assumption is wrong. Git credentials and signing keys are kept outside the sandbox, the isolated VM where the session runs its commands. A proxy does the authenticating for the session, using scoped credentials. Farah adds one caveat, since her company is weighing a move to its own servers: in a self-hosted environment, where sessions run on the organization's infrastructure, the company's own deployment supplies the git credentials.